**A pairing session: the first Claude Managed Agents script in Python**

Priya had a Claude Managed Agents session (a beta feature) in a variable named `session` and asked Tomas what to call next.

"Three SDK methods handle events," he said, "and each takes the session ID first. `client.beta.sessions.events.stream` opens a live stream as a context manager, `client.beta.sessions.events.send` submits a list of events, and `client.beta.sessions.events.list` returns the history."

She began typing the `send` call on the first line. Tomas stopped her: a stream delivers only what is emitted after it opens, so sending first is a race in which early events can be lost. She moved the call inside the `with` block.

```python
with client.beta.sessions.events.stream(session.id) as stream:
    client.beta.sessions.events.send(
        session.id,
        events=[
            {
                "type": "user.message",
                "content": [{"type": "text", "text": "List the open TODO comments"}],
            },
        ],
    )

    for event in stream:
        match event.type:
            case "agent.message":
                for block in event.content:
                    if block.type == "text":
                        print(block.text, end="")
            case "session.status_idle":
                break
            case "session.error":
                break
```

"Why so much nesting for one sentence?" she asked. He pointed at the layers: `events` is a list, each event has a `type`, and a `user.message` holds a `content` array of blocks, here a single block of type `text`.

Priya then read the loop aloud. It branches on `event.type`. An `agent.message` carries the agent's response, so the code walks `event.content` and prints `block.text` for text blocks only. A `session.status_idle` event means the agent has stopped and is waiting for input, and a `session.error` event reports an error. Either one ends the loop. Tomas suggested printing the error before the second `break`, and she added that to her list.